Direct access to a Foundry resource and access through a proxy are configured differently on a self-hosted Claude Managed Agents server with the `foundry` provider. For direct access, the server needs the resource name and calls `https://<resource>.services.ai.azure.com/anthropic`. For a proxy or any other address, it needs a URL whose ending is `/anthropic`. The name belongs in `inference.foundry.resource` and the URL in `inference.foundry.base_url`. Choose between them, because the two settings aren't meant to be set together.